# Worked example: planning Zoom video for an existing GTK app on Linux

Suppose a team maintains a native Linux desktop application written with GTK and wants to embed the Zoom Video SDK for Linux in it. The Zoom plugin, a Claude plugin that helps plan, build and debug Zoom integrations, has guidance for this case. It is found in the GitHub repository anthropics/knowledge-work-plugins, in the file `partner-built/zoom-plugin/skills/video-sdk/linux/examples/qt-gtk-integration.md`, part of the plugin's `video-sdk` skill. The example is titled "Qt/GTK Integration (Linux)".

The team first checks that the guidance is meant for them. The pattern is intended for embedding the Linux SDK into a native desktop UI that already exists, which describes their application. A team with an existing Qt app would reach the same conclusion.

Their plan then takes three work items from the example's list for native UI apps.

The first item concerns the application lifecycle. The example says to "integrate SDK init/join into your app lifecycle", so the team makes initializing the SDK and joining part of the lifecycle that their GTK app already has.

The second item concerns where the video appears. Following the instruction to "render video into your window surface", they plan to draw the video into their application's own window surface.

Threading is the third item, and the example phrases it as a caution: "handle threading carefully". It gives no further detail on how to do so, which leaves the specific threading design to the team.

If the integration later breaks, the same plugin offers the `/debug-zoom` workflow for triage.